**So once the peer analysis is finished, which numbers does the financial-services DCF command actually keep, and what are they for?**

The discounted cash flow (DCF) command in the financial-analysis plugin of anthropics/financial-services lists four key outputs to capture from the comps, the analysis of comparable public companies. Two are multiples of enterprise value (EV). The median EV/EBITDA multiple informs the exit multiple for the terminal value, and the median EV/Revenue multiple serves as a sanity check on what the DCF produces. The other two are operating figures. Peer growth rates act as the benchmark for revenue projections, and peer margins act as the benchmark for margin assumptions.